An embedded systems engineer uses claude.ai for general writing and Claude Code for firmware. The add-ons he turned on in claude.ai have nothing to do with his code, and he would rather they stayed out of his terminal.

They show up because skills and plugins enabled on a claude.ai account now sync to Claude Code terminal sessions signed in with the same account. Claude Code lets him opt out, with one option for each kind of item:

- Setting `syncClaudeAiSkills` to `false` opts out of syncing skills.
- Setting `syncClaudeAiPlugins` to `false` opts out of syncing plugins.

Because he wants neither, he sets both to `false`. A colleague who wants her skills in the terminal but not her plugins would set only `syncClaudeAiPlugins` to `false`.